**Checking my understanding: the instructions for a Claude Tag Slack channel max out at 8,192 characters, and white space at the start and end doesn't count?**

Both points are correct. In the Anthropic Terraform provider's `anthropic_beta_claude_tag_slack_channel` resource, `settings.instructions` is a string of instructions for Claude. Its limit is 8,192 characters, measured after leading and trailing white space is trimmed.

```terraform
settings = {
  enabled      = true
  instructions = "Keep replies short."
}
```

Null clears the instructions, and so does blank text. Leaving `instructions` out of `settings` clears them too, including on the first apply to a channel that is already set up. Cleared instructions are inherited, and the old text cannot be restored, so copy any stored text you want to keep into `settings`.